Preserved thinking interacts with compaction on demand, the beta Claude API feature that summarizes older turns when the application asks. On Claude models with preserved thinking, turns that are kept after compaction hold on to their thinking, subject to certain conditions. Those conditions are relevant only to an application that sends thinking blocks back and also keeps recent turns or compacts in the background. Other applications can ignore them.